**Q1 of the launch-your-agent interview: the job**

Q1 in the launch-your-agent skill's founder interview for Claude Managed Agents is "Tell me about yourself and what you'd like to build." It listens for two things: a job containing real judgment-and-tool work, and inputs that the founder can actually provide. The answer maps to the agent's `name`, the core of its `system` prompt, and one of four archetypes: ops chore, research-analyst, product probe or customer-facing worker. Recurrence is not required, since it only decides the cadence question asked later in Q5.